Volunteer coordinators at a food bank use an agent that reads a Slack channel for shift requests and posts confirmations. That takes two permissions, which the developer holds as a Java list. She isn't sure how the list, the refresh token and the app's client details fit into the stored login.

They all go in the `refresh` block of an MCP OAuth credential, which Claude Managed Agents keeps in a vault (a credential container attached to sessions). For a new credential, the Anthropic Java SDK's beta API builds the block like this:

```java
var refresh = BetaManagedAgentsMcpOAuthRefreshParams.builder()
    .tokenEndpoint("https://slack.com/api/oauth.v2.access")
    .clientId("1234567890.0987654321")
    .scope("channels:read chat:write")
    .refreshToken("xoxe-1-...")
    .clientSecretPostTokenEndpointAuth("abc123...")
    .build();
```

Multiple scopes are written as one string with a space between them, so her list becomes `"channels:read chat:write"`. The finished object is passed to `.refresh(...)` on `BetaManagedAgentsMcpOAuthCreateParams.builder()`.